A travel booking startup wants to adopt a third-party bundle that teaches Claude to build itineraries. The platform engineer's worry is simple: could this bundle send the company's data somewhere else?

The bundle is an Agent Skill, a directory containing `SKILL.md` plus any scripts and resources. Network access in a Skill, whether URLs, API endpoints or network calls, is rated High concern in enterprise review because it is a potential data exfiltration vector.

Two steps of the review checklist address it before deployment. First, the engineer searches both scripts and instructions for these patterns:

```
http
requests.get
urllib
curl
fetch
```

Second, for any external URL the Skill references, the engineer confirms the redirect destination by verifying that it points to an expected domain. A link labeled as an airline's schedule feed, for example, should lead to the domain the team expects for that feed.